Inventory day at a hardware wholesaler is tomorrow, and the stock-count plugin has disappeared for the warehouse staff since the latest upload. A proper fix will take longer than they have.

Claude Platform's Plugins API lets the developer return the plugin first and fix it afterward, provided it is organization-owned and sits in a `manual` marketplace. The served version is the one that members get, and `served_version_id` selects it. Setting `served_version_id` to an earlier version whose content scan does not withhold the plugin gives it back to members.

The rollback has a lasting cost. Choosing a served version pins the plugin permanently. From then on a corrected upload does not reach the warehouse staff by itself, and it is served only when someone chooses it. The developer should weigh that before making the change and plan a deliberate step for serving the fix.